Shop staff use a bicycle-repair helper for a full shift in one conversation: a slipping chain at nine, a brake squeal at ten, a bent rim by noon. The developer noticed that reasoning about the morning's bikes was still being paid for in the afternoon, because thinking blocks, Claude's reasoning from earlier turns, are billed as input tokens while they stay in the context.

Thinking block clearing on the Claude API removes those blocks from earlier turns, so they stop adding to the input.

It has two costs. Claude loses that reasoning, which matters if a mechanic returns to the nine o'clock chain. And if the helper uses prompt caching, which bills earlier turns at the cache read rate, the cache misses from the first cleared block onward. The developer should weigh the tokens removed against the cache hits given up.